Analytics API keys and Claude API keys do not work with the Compliance API. An Analytics API key is created on the API settings page in claude.ai and is meant for the Claude Enterprise Analytics API. A Claude API key (`sk-ant-api03-...`) comes from the API keys page in the Claude Console and is meant for calling Claude models through the Claude API.